**Did Anthropic release something for Swift developers who want Claude inside Apple's AI framework? When was that?**

Yes. On June 9, 2026, Anthropic's changelog on claude.com announced a new Swift package that lets developers call Claude from Apple's Foundation Models framework, the framework through which apps use Apple's on-device model. The package was announced as a beta. The changelog entry is titled "Call Claude from Apple's Foundation Models framework," and it summarizes the release in one line: "A new Swift package, in beta, puts Claude behind the same API as Apple's on-device model."